**Q: If I supply my own server certificate for a Claude Enterprise MCP tunnel on Docker Compose, it still auto-renews, yes? And may I issue it from a CA that other teams share?**

Neither holds. With the "your own server certificate" option, the deployment runs no setup component and no renewal job. Renewing the certificate before it expires is your task.

The certificate authority (CA) should be dedicated to the tunnel. The risk is impersonation: anyone who holds one of the tunnel's connect tokens can pose as your proxy if they can get a certificate for your tunnel domain from your CA. This option fits when the CA key must stay out of the deployment, and in return you create the dedicated CA and issue the certificate yourself.